Data engineers who want to see how Anthropic's internal data engineering team passes much of its reactive work to Claude can watch a session that demos the team's daily Claude Code workflows. The presenters also walk through failure modes to watch for. That session is the on-demand webinar "Claude Code for Data Engineering", which Anthropic hosts on claude.com.